No memory-specific tool exists in Claude Managed Agents, so a developer looking for one to enable will not find it. Recalling and saving information across sessions is done through the filesystem. Once a memory store (public beta, text documents that outlive a session) is attached, the agent uses the same six standard file tools it uses on other files: `bash`, `read`, `write`, `edit`, `glob` and `grep`. It points them at the store's location in the session container, which is `/mnt/memory/<store-name>/`, one directory per attached store.